Wei shipped a Python tutoring chatbot that condenses its history when it grows long. He chose the cutoff once, never looked again, and cannot say how often condensing happens or whether answers suffer afterwards.

For SDK-based context compaction, which replaces history with a summary past a token threshold, the Claude Cookbook tutorial of November 24, 2025 recommends monitoring when compaction triggers, verifying that quality is maintained, and adjusting the threshold to the workflow's needs. The tool runner's `compaction_control` (Anthropic SDK 0.74.1 or later) triggers automatically; in Wei's manual loop he logs the check himself after each `client.messages.create` response:

```python
usage = response.usage
total_tokens = (
    usage.input_tokens
    + (usage.cache_creation_input_tokens or 0)
    + (usage.cache_read_input_tokens or 0)
    + usage.output_tokens
)
if total_tokens > COMPACTION_THRESHOLD:
    print(f"Compacting at {total_tokens} tokens")
```

Conversations needing extensive historical context get a higher `COMPACTION_THRESHOLD`. Opus 4.6 users are pointed to server-side compaction.